# Troubleshooting: the retrieved vault credential has no token

**Product:** Claude API, beta endpoint Retrieve a Credential.

**Symptom.** You call `GET /v1/vaults/{vault_id}/credentials/{credential_id}` to fetch a single credential stored in a vault. The request returns 200, but the `auth` object looks incomplete. It resembles this one from Anthropic's example response:

```json
"auth": {
  "mcp_server_url": "https://example-server.modelcontextprotocol.io/sse",
  "type": "static_bearer"
}
```

The type says `static_bearer`, and the MCP server URL is present, yet there is no bearer token anywhere in the object.

**Cause.** This is the intended behavior. The endpoint returns a `BetaManagedAgentsCredential` object, the Claude API's representation of a credential stored in a vault, and sensitive fields of that object are never returned in responses. The two fields above are all that the example's `auth` object contains. A missing token in the response is therefore not evidence that something went wrong with the request.

**What to check instead.** If your real question is whether you reached the right record, compare the identifying fields. In the example response, `type` is `"vault_credential"`, the credential's `id` is `vcrd_011CZkZEMt8gZan2iYPQfSkw`, and its `vault_id` is `vlt_011CZkZDLs7fYzm1hXNPeRjv`. The credential ID there starts with `vcrd_` and the vault ID with `vlt_`, which makes the two easy to tell apart when you compare them with the values in your request path.

**Resolution.** Remove any code that expects to read the secret from this response, and use the call for the non-sensitive fields that it does return.